Counting summaries reliably requires two things from a Claude Messages API request: a known token level at which summarization starts, and a stop right after the summary step. A single threshold compaction edit supplies both, sent with `betas=["compact-2026-01-12"]` in the Python SDK:

```python
context_management = {
    "edits": [
        {
            "type": "compact_20260112",
            "trigger": {"type": "input_tokens", "value": TRIGGER_THRESHOLD},
            "pause_after_compaction": True,
        }
    ]
}
```

`TRIGGER_THRESHOLD` is the application's own constant and must be at least 50,000. Whenever `response.stop_reason == "compaction"`, the client adds one to its `n_compactions` counter and appends `response.content` to `messages` in an assistant turn. Looking for the `compaction` block instead also catches pauses that end in `refusal`.